**`telemetry.forward_to`**

`telemetry.forward_to` in the Claude apps gateway's `gateway.yaml` is the list of destinations that receive forwarded OTLP telemetry. Each destination has a `url` and `headers`, such as an `Authorization` header whose token comes from an environment variable. The gateway doesn't buffer, retry or store telemetry, so an export that fails to reach a destination is dropped and a warning is logged.

```yaml
telemetry:
  forward_to:
    - url: https://otel.internal.example.com:4318
      headers:
        Authorization: Bearer ${OTEL_TOKEN}
```